Representation rules in the `k12-check-for-understanding` skill, from Anthropic's anthropics/k12-teacher-skills repository, differ by rigor. A conceptual math check for grades K–8 must have at least one item that includes or describes a diagram, number line, area model or tape diagram. A procedural check must have at least one item showing work as a student would: a partially worked problem, a worked example with an error to find, or a show-your-work prompt. If the confirmed component names a representational form, Claude uses that form.